Claude Managed Agents takes the agent loop off the developer's hands. It is a hosted product, so Anthropic runs the loop, and by default Anthropic also runs the sandbox and the infrastructure. The developer defines the agent and its environment. A `self_hosted` environment changes one part of this split: the agent's tools then execute on the developer's own worker, while the loop stays with Anthropic.